**What will I have to fill in when I open a pull request against the Claude Cookbooks repo?**

The GitHub repository anthropics/claude-cookbooks keeps a pull request template at `.github/pull_request_template.md`, and it has five sections. In order, they are Description, Type of Change, Cookbook Checklist (if applicable), Testing, and Additional Context.

Description is where you explain your changes. Type of Change, Cookbook Checklist and Testing contain checkboxes. The Cookbook Checklist is meant for new cookbooks or significant updates to existing ones, which is why its heading says "(if applicable)". Additional Context, the last of the five, is the place for any other context, screenshots or information about the pull request, and for links to related issues, documentation or discussions.